**Q: Tests are green and the typecheck is clean, so once Claude Code says it's done there's nothing left to check, correct?**

Not quite, because tests and typechecks miss some kinds of problem. After Claude says it's done, you can run this command in the same Claude Code session:

```text
/verify
```

`/verify` has Claude build the app, run it and look at the result. Seeing the running app catches problems that passing tests and a clean typecheck don't reveal.

Don't confuse it with `/code-review`, which examines the diff in a fresh subagent that hasn't seen your conversation. That command reviews the code changes, while `/verify` looks at the app when it is built and running.